**What the MongoDB retrieval builders return**

`build_vector_pipeline`, `build_lexical_pipeline`, `build_rank_fusion_pipeline` and `build_graph_pipeline`, the Python retrieval builders in the Claude Cookbook's MongoDB Atlas recipe for Claude Managed Agents, each return a list of MongoDB aggregation stages. A list like that can be lifted into your own collection and your own agent's tools. The recipe's fraud-review agent calls these same functions through its custom tools. With `pymongo`, the list goes straight to `aggregate` on a collection object `coll`, here using the stored embedding of a fetched document `query_doc`:

```python
hits = list(coll.aggregate(build_vector_pipeline(query_doc["embedding"], limit=3)))
```